One application security engineer supports three teams whose services are written in different languages, and a single generic checklist fits none of them well. Anthropic's guide "Scaling agentic coding across your organization" says organizations can use agentic coding tools themselves as security reviewers, and two of its practices apply here. The first is multi-layered security analysis, in which Claude Code is configured to perform different types of review: static analysis for common vulnerabilities, architectural review for security patterns, and compliance checking against internal policies. The second is context-aware vulnerability detection, in which Claude Code is taught the team's specific technology stack and security requirements. The guide's reason is that a Node.js application has different security considerations than a Python Flask app or a Go microservice, so the engineer tailors the review to each service's stack.